`File created successfully at: /memories/customers.txt` is the confirmation an application would send back after storing a brand-new memory file at that location. The Claude API memory tool runs client-side, so Claude supplies the destination in `path` and the contents in `file_text`, and your code does the writing:

```json
{
  "command": "create",
  "path": "/memories/customers.txt",
  "file_text": "Acme Corp prefers email follow-ups.\n"
}
```

The template `File created successfully at: {path}` is recommended and not mandatory. The command that makes new files this way is `create`.